**What the no-connection time limit ends**

The no-connection time limit on a Claude Desktop SSH host caps how long Claude Desktop's remote server runs with no connection from the app. At the limit, the remote server stops and ends its Claude Code engines and nearly all of what they started, such as a `tmux` server or a `nohup` job. It doesn't end Claude Desktop's terminal tabs or what the user started from a login outside Claude Desktop.